Documentation generation is a code modernization use of Claude Code that Anthropic describes for undocumented legacy code. According to Anthropic, teams use Claude Code to create modern documentation from such code. The stated aim is capturing institutional knowledge, the understanding an organization has built up about its systems, before that knowledge is lost.